**`ending_at` rounds down, the same way as `starting_at`**

`ending_at` never moves forward to complete a bucket in Claude Platform's beta Usage and Cost Analytics API. Like `starting_at`, it drops to the preceding UTC bucket boundary, or to the hour if `time_bucket_width` isn't set. With `time_bucket_width=1h`:

| Parameter | Sent | Treated as |
|---|---|---|
| `starting_at` | `2026-09-01T10:43:00Z` | `2026-09-01T10:00:00Z` |
| `ending_at` | `2026-09-01T15:43:00Z` | `2026-09-01T15:00:00Z` |

The response therefore runs from 10:00 to 15:00 UTC.